**Q: We have `entra_sso=1` on for Claude for Office. Which values should the bootstrap handler expect for audience, issuer and expiry?**

With `entra_sso=1` in the manifest, the add-in sends an Entra JWT to your bootstrap endpoint, the service that returns per-user config, and the endpoint must validate it before trusting it.

- `aud` must be `c2995f31-11e7-4882-b7a7-ef9def0a0266`, the add-in's default app ID. If you set `graph_client_id` in the manifest, expect your own app's GUID instead. Any other value means the token wasn't minted for this.
- `iss` must be `https://login.microsoftonline.com/<YOUR_TENANT_ID>/v2.0`, which names your tenant. Reject other tenants.
- `exp` must not have passed. Libraries handle this check, so don't hand-roll it.

Setting `entra_scope` in the manifest changes the expected `aud` to your API's Application ID URI.